An associate at a private equity fund wants a company's numbers on the opening page of its profile and is tempted to show both a grid of figures and a graph. The fsi-strip-profile skill, found in the investment-banking plugin of Anthropic's anthropics/financial-services repository, tells Claude to choose one. In its four-quadrant first page, the bottom-left quadrant is Key Financials, shown as a table or a chart but not both.

The quadrant covers revenue, EBITDA, margins, EPS (earnings per share) and free cash flow. It also carries valuation: market cap, enterprise value and multiples. All of this must fit an area at x=0.3, y=3.7 that is 4.7 inches wide and 3.5 inches tall. For a single-slide profile, the skill favors the table because it is more space-efficient.